A freelance event planner who uses Claude every day has heard from a colleague that there is a listing for bringing a whole collection of outside services into Claude, and she wants to find it and check what it claims to do before she sets it up. The entry she is looking for is PlayMCP, which is listed in the Claude marketplace on claude.com at https://claude.com/marketplace/plugins/playmcp. Its one-line description reads "Connect and use PlayMCP servers in your toolbox." That line tells her the purpose: the listing connects Claude users to servers from PlayMCP that they keep in a toolbox. To proceed, she opens the PlayMCP page and selects the "Add to Claude" option, which opens in a new tab.